**Who Drives the Loop? Server-Side and Client-Side Iteration in the Claude API**

An agent that uses tools works in a cycle: it requests an operation, reads the outcome, and decides what to do next. In the Claude API, the owner of that cycle depends on the kind of tool involved.

Server-executed tools cover web search, web fetch and the code sandbox. Anthropic runs them, and your application reads their results without having to produce any. The cycle for these tools turns inside Anthropic's infrastructure. One request from your code can set off several web searches or code executions before anything comes back. The model issues a search, examines what it found, judges whether another search is needed, and repeats until it has enough, and your application takes no part in those steps.

User-defined client tools sit at the other end. You write them to expose custom business logic, internal APIs or proprietary data, and your application both executes each call and keeps the agentic loop going.

The server's cycle is bounded by an iteration limit. A model that finishes within the limit normally returns `stop_reason: "end_turn"`. A model that is still working when it reaches the cap returns `stop_reason: "pause_turn"`, which marks the turn as unfinished. Your application resumes it by sending the conversation again with the paused response included, and the model carries on from the point where it stopped. An application that enables only server tools therefore still needs to inspect `stop_reason` before treating a response as the final answer.